A federation rule for an Okta service app, in Claude API Workload Identity Federation, matches Okta tokens and targets an Anthropic service account. In this example, `subject_prefix` is the Okta Client ID and `audience` is the fixed Anthropic value. The rule also names an issuer, a workspace, an OAuth scope and a 600-second token lifetime.

```json
{
  "name": "okta-pipeline",
  "issuer_id": "fdis_...",
  "match": {
    "subject_prefix": "0oa1b2c3d4e5f6g7h8i9",
    "audience": "https://api.anthropic.com"
  },
  "target": { "type": "service_account", "service_account_id": "svac_..." },
  "workspace_id": "wrkspc_...",
  "oauth_scope": "workspace:developer",
  "token_lifetime_seconds": 600
}
```